**Entry format and limits of `allowed_domains` and `blocked_domains`**

`allowed_domains` and `blocked_domains`, the two domain lists in the `web_search` tool config of the Anthropic Terraform provider's `anthropic_beta_bedrock_agent` resource, follow the same format rules. Each entry is a plain hostname, like "docs.example.com", written with no scheme or port, although an optional path suffix is accepted. Either list holds at most 64 entries. An empty list is rejected, and the field should be omitted instead.

```terraform
web_search = {
  allowed_domains = ["docs.example.com"]
}
```